**Q: Comparing two protocols across several points with the Blockworks plugin in Claude. Which component suits that?**

Use crypto-analyst. It is the crypto research analyst agent in the Blockworks plugin for Claude, and it answers multi-part questions about assets, protocols and markets. Its answers draw on two kinds of Blockworks material: documents and datasets. The plugin's marketplace listing names comparisons and deep dives among the uses that crypto-analyst is meant for, so a comparison of two protocols on several points matches its stated purpose. The plugin's separate `/research` command researches a crypto asset, protocol or topic and writes a cited brief.